**Q: Team wants to pause the preserved-thinking migration until QA builds an eval suite next quarter. Sensible?**

There's no need to pause. State clearly in your report that no eval exists, then continue. Preserved thinking on Claude API models such as Claude Fable 5.2 invalidates `thinking` blocks once the system prompt, tools or earlier messages change, and the count of dropped blocks is already a measurement. Any fix that removes a history edit is safe to propose without an eval.

A minimal eval becomes the next step only for the three fixes that can change behavior: a new compaction scheme, dropping thinking at a boundary, and changing what Claude is told or trusts. Even among those, a safety fix doesn't wait for it.